Customer-managed encryption keys (CMEK) put your key management service (KMS) in the path of Anthropic's storage operations. Anthropic encrypts stored data with data keys, and your key wraps and unwraps them. Every one of those wraps or unwraps is a round trip to the KMS, so reading and writing stored data can take a little longer.